The data preparation reference in the scvi-tools skill of Anthropic's Bio-Research plugin labels one step as critical: raw counts must always be preserved before any normalization. They are copied from `adata.X` into a layer of the AnnData object named `counts`. After that, the data can be normalized for other purposes, such as highly variable gene selection, while scvi uses the counts layer.

```python
adata.layers["counts"] = adata.X.copy()
```